# The sandbox behind Claude's computer use tool

The computer use tool on the Claude API gives Claude screenshot, mouse and keyboard control of a desktop. A request enables it with the entry `{"type": "computer_toolset_20260801"}` in `tools`, which needs no beta header and works with models such as Claude Opus 5.6 (`claude-opus-5-6`). The desktop has to exist somewhere, so computer use requires a sandboxed computing environment in which Claude can safely work with applications and the web.

Five parts make up that environment:

1. **Virtual display.** A virtual X11 display server, run with Xvfb, renders the desktop. Claude sees it as screenshots and controls it through mouse and keyboard actions.
2. **Desktop environment.** A lightweight Linux UI, with Mutter as the window manager and Tint2 as the panel, gives Claude a consistent graphical interface.
3. **Applications.** Preinstalled Linux programs such as Firefox, LibreOffice, text editors and file managers are available for completing tasks.
4. **Tool implementations.** This integration code turns an abstract request such as "move mouse" or "take screenshot" into a real operation in the virtual environment.
5. **Agent loop.** This program handles communication in both directions. It sends Claude's actions to the environment and carries the results, such as screenshots and command outputs, back to Claude.

Claude has no direct connection to any of this. The developer's application stands in between and does four things: it receives Claude's tool use requests, translates them into actions in its own computing environment, captures what results, and returns those results to Claude. When Claude asks for a `left_click` in Firefox, for example, the click happens only because the application's tool implementation performs it on the virtual display.